Developers at an investment firm may want research, risk, reconciliation, or surveillance agents of their own, ones that follow the firm's methods and work with its data. They can build them on the agent loop behind Claude Code, which is available in library form. That library, per Anthropic's guide "The AI investment firm," is the Claude Agent SDK, where SDK stands for software development kit.